**I've looked at a few commerce integrations, and my impression is that Shop by Razorpay handles checkout in a single tool and has nothing for offers. True?**

Neither part holds. Shop by Razorpay, Razorpay's listing on the Claude marketplace, has three tools for offers: `get_offers`, `apply_offer` and `remove_offer`. Checkout and orders are covered by four more: `get_address`, `create_checkout`, `complete_checkout` and `get_order_status`. Creating a checkout and completing it are therefore separate tools, alongside one named for getting an address and one named for getting an order's status. Together these seven make up half of the 14 tools that Shop by Razorpay provides.